A hiring manager who needs to revise an onboarding plan drafted with Claude can do so without leaving Claude, either by editing the text or by commenting. Access is not automatic: nobody else can open the plan until the person who owns it clicks Share, adds them, and, for editing, grants edit access. The feature behind this shared editing is Claude Docs.